**Local stdio in the `mcp-server-dev` skills**

Local stdio is one of the four deployment paths that the `mcp-server-dev` agent skills offer for a Model Context Protocol (MCP) server, and it remains available for prototyping. It comes with a noted upgrade path: once the server is ready to distribute, it can move to MCP Bundles (MCPB), which package a local server with its runtime as a single `.mcpb` archive.